**One signal, one process**

For a clean stop of the orchestrator in a Claude Code self-hosted environment (public beta on Team and Enterprise plans), the process supervisor should deliver exactly one `SIGTERM`, and only to the orchestrator. Two things go wrong otherwise. A repeated `SIGTERM` ends the `--shutdown-drain-sec` wait early; that flag, which needs Claude Code v2.1.299 or later, sets how long running `spawn-runner` hooks have to finish. A signal that also reaches the hooks can kill one before its workload is submitted. The second failure comes from leaving systemd at its default, `KillMode=control-group`, though the right replacement depends on how the hook launches runners.